**When a sandboxed command needs the network**

A command running in the sandbox may need network access during a Claude Agent SDK session. An application finds out which host is involved by reading `host` from the input argument of its `canUseTool` callback (`can_use_tool` in Python), the handler for Claude's approval requests. These requests can be distinguished from ordinary tool approvals and from clarifying questions because the tool name delivered to the callback is `"SandboxNetworkAccess"`.